**Q: Once I give Claude a job in Slack, is it fire and forget? What if it heads the wrong way?**

You are not locked out after the handoff. With Claude Tag, the product that puts Claude in your team's Slack workspace, you can steer and correct it after you have handed it work. If the direction is off or something needs fixing, you can step in. Steering and correcting are among the skills taught in the Claude Academy course "Introduction to Claude Tag," and claude.com has a related guide titled "Good habits for scoping and reviewing work."